A meeting-notes product moves its summaries from Claude Haiku 4.5 to Claude Sonnet 5.6. The engineer copies over a config value, taken months ago from an error message, for how much traffic to add per minute.

That number shouldn't be reused. On the Claude API, each model has its own ramp limit, a cap on how fast an organization's token usage can grow. Two values shape it: the step, which is how far usage can go above the recent per-minute peak each minute, and the starting amount, the floor the limit never drops below. Both vary by model, and both can change.

A ramp limit 429's message usually states the current ramp limit, the step, and the rate limit, so read current figures there and shift heavy traffic between models gradually.